**How do I install Anthropic's Bio-Research plugin and see what it offers?**

Two commands are involved. The first installs the plugin by naming the GitHub repository, anthropics/knowledge-work-plugins, followed by the plugin name, bio-research. The second, `/start`, is run after installation and shows which tools are available.

```bash
# Install the plugin
/install anthropics/knowledge-work-plugins bio-research

# Run the start command to see available tools
/start
```

The Bio-Research plugin can be installed directly in Claude Code, and it can also be used with Claude Cowork.